**"Adaptive thinking" and "extended thinking": two names for one feature?**

*I've always treated them as synonyms. Now I'm reading about Claude Haiku 5.5 and I'm less sure.*

They are different modes. Extended thinking is the manual mode found on earlier Claude models, where you set a thinking allowance yourself through `budget_tokens`. Adaptive thinking leaves the amount of thinking to the model, and you steer that decision with the effort parameter.

Claude Haiku 5.5 supports adaptive thinking, and it is on by default. The control to reach for on this model is `effort`. When a Claude API request to `claude-haiku-5-5` sets no effort value, the default is `medium`.